Moving a session that already exists on local disk into a remote store requires getting it into a `SessionStore` adapter. The Claude Agent SDK for Python gained a function for this migration in version 0.1.65. It replays the on-disk session into whichever adapter the application uses, and its name is `import_session_to_store()`.